**Recipe: a reusable fixture for trying interleaved thinking without a real tool (Python SDK)**

Interleaved thinking is reasoning that Claude does between tool calls. Observing it on the Messages API needs no inventory database, because a hard-coded history can stand in for the first half of the loop.

```python
client = anthropic.Anthropic()
tool_use_id = "toolu_01D7FLrfh4GYq7yT1ULFeyMV"

TOOLS = [{
    "name": "get_record",
    "description": "Get a product or supplier record by ID.",
    "input_schema": {
        "type": "object",
        "properties": {"id": {"type": "string"}},
        "required": ["id"],
    },
}]

def probe(result_text):
    response = client.messages.create(
        model="claude-opus-5-6",
        max_tokens=16000,
        thinking={"type": "adaptive", "display": "summarized"},
        tools=TOOLS,
        messages=[
            {"role": "user",
             "content": "Will product MUG-7 sell out before a reorder lands?"},
            {"role": "assistant", "content": [
                {"type": "tool_use", "id": tool_use_id,
                 "name": "get_record", "input": {"id": "MUG-7"}}]},
            {"role": "user", "content": [
                {"type": "tool_result", "tool_use_id": tool_use_id,
                 "content": result_text}]},
        ],
    )
    for block in response.content:
        match block.type:
            case "thinking" if block.thinking:
                print(f"Thinking: {block.thinking}")
            case "tool_use":
                print(f"Tool call: {block.name}")
            case "text":
                print(block.text)

probe("stock: 140, sales by week: 20, 35, 61, suppliers: SUP-2, SUP-5")
```

**Ingredients.** The single tool, `get_record`, accepts an object with one required string, `id`. The history holds three messages: the question, the assistant's `tool_use` block, and a user message whose `tool_result` repeats the same ID in `tool_use_id`.

**The setting that makes reasoning readable.** `display` set to `"summarized"` is what lets you read the thinking blocks. Since the request ends with a tool result, the response from Claude Opus 5.6 can open with thinking about that result.

**Printing.** The guard `if block.thinking` passes over thinking blocks whose text is empty. Tool calls are reported by `block.name` and prose by `block.text`.

**Caution.** The assistant message here is a stand-in with no thinking blocks. In a live loop it is Claude's real first response, sent back whole with any thinking blocks it contained, and you read the thinking blocks of every response in the loop.